**Worked example: opening one more host to a Claude Managed Agents environment**

A team runs a reporting agent on Claude Managed Agents. Its sessions use an environment, which is a reusable configuration template for the containers where the agent's tools run. The team created it with the TypeScript SDK, under the `client.beta` namespace:

```ts
const env = await client.beta.environments.create({
  name: "my_env",
  config: {
    type: "cloud",
    networking: { type: "limited", allow_package_managers: true, allow_mcp_servers: true },
  },
});
```

Two details of this call are easy to miss. The `networking` object is nested in `config`, beside `type: "cloud"`, and is not a sibling of `name`. The beta identifier `managed-agents-2026-04-01` is absent from the code because the SDK supplies it on its own. At the HTTP level, the create operation is `POST /v1/environments`.

A week later the agent needs to reach `api.example.com`. The `limited` policy denies by default, so the host has to be added to `allowed_hosts`.

1. Find the environment. `GET /v1/environments` returns a paginated list that is controlled by `limit` and `page`.
2. Read its current configuration with `GET /v1/environments/{id}`.
3. Send the change with `POST /v1/environments/{id}`. Updates use `POST` on the environment's own path.

The team then retries the request from a session that was already running before step 3, and the host is still unreachable. That result is expected. An update reaches only new containers, and a session that already exists holds on to the configuration that it started with. The meaningful test is a new session that references the same `environment_id`, since that session picks up the edited host list.